**Q: I've run legal ops both at a big firm and in-house. How do the ai-governance-legal setup questions differ between those two settings?**

The topics differ, but both paths use the same standard escalation chain. In the cold-start interview of the ai-governance-legal plugin from Anthropic's claude-for-legal repository, a midsize or large firm is asked about its approval chain, its billing thresholds, and who signs off above the user. An in-house team is asked about its escalation matrix, who the GC or CLO is, and when something goes to the business. In-house, midsize and large-firm users all get the escalation chain as designed in Part 4 of the interview.